**`session_ids[]` and `slack_channel_ids[]` filters**

`session_ids[]` limits the Claude API's beta Get Cost By Dimension report to usage incurred by particular Claude Managed Agents sessions, identified by tagged IDs of the form `sesn_...`. `slack_channel_ids[]` limits it to usage that originated in particular Slack channels. Both accept at most 100 items. The related breakdowns are `group_by[]=session_id` for per-session values and `group_by[]=slack_channel_id` for per-channel values. Requests from organizations with HIPAA readiness enabled return a 400 error.

```http
GET /v1/organizations/analytics/cost?starting_at=2026-09-01T00:00:00Z&session_ids[]=sesn_...&group_by[]=session_id
anthropic-beta: analytics-usage-cost-2026-08-24
```